**New to this. In the plugin versions URL, do I put the plugin's name, like "Code Review Helper"?**

Put the Plugin's ID there, not its display name. In Anthropic's Plugins API (for Claude Enterprise organizations without HIPAA readiness enabled), List Plugin Versions has one path parameter, `plugin_id`, and it is the ID string of the Plugin. You can recognize it by the `plugin_` prefix, as in `plugin_01JyHfbRkZvD1gW7oTqXc3Ne`. With that ID, the request line looks like this:

```
GET /v1/organizations/plugins/plugin_01JyHfbRkZvD1gW7oTqXc3Ne/versions
```

Watch out for the similar-looking IDs in the response. An individual version has an `id` such as `pluginver_01KaZmQpRsTuVwXyZ2b4c6d8`, which identifies that version and is not the Plugin ID the path asks for.